An EHR integration analyst is sketching a coding reference workflow and has listed what it must do: find codes from words, pull up a known code, confirm billability, and browse related codes. He asks whether Claude can handle all of it. Claude's ICD-10 connector provides six tools that match his list. `search_codes` finds diagnosis or procedure codes by description or by code. `lookup_code` returns the details of a code that is already known. `validate_code` checks existence and HIPAA validity. For browsing, `get_hierarchy` returns the family tree under a category prefix, `get_by_category` navigates diagnosis codes by chapter or 3-character category, and `get_by_body_system` retrieves ICD-10-PCS procedure codes for an anatomical system. He connects ICD-10 Codes to Claude and phrases requests in plain language, such as "Validate code E11.65 for HIPAA billing."